**What does the MCP Inspector actually send once DPoP is enabled? And will it break against an authorization server that doesn't do DPoP?**

DPoP (RFC 9449, sender-constrained tokens) is defined for MCP by an experimental extension and is off by default in the MCP Inspector. After you enable it for a server, the Inspector generates one ES256 key for that server and signs a DPoP proof on every token request.

The next step depends on the authorization server's answer:

- **`token_type: DPoP`**: the token is presented under the `DPoP` scheme, with a fresh proof on every request to the MCP server. A `use_dpop_nonce` challenge is answered once.
- **Bearer tokens**: an authorization server that ignores the proof and returns Bearer tokens is unaffected, so that setup keeps working.